Ten minutes is the upper limit for `timeoutMs`, an option that Claude Code 2.1.333 added to the `$.http.fetch` call used by mods, the code that plugins supply. In that version `$.http.fetch` also began accepting `redirect: "manual"` and request bodies in the form `{ base64 }`. For consuming a response body while it is still arriving, the release introduced a separate call, `$.http.stream`.